**Declaring a 1M window for a gateway model in Claude Code**

Your gateway model may really hold 1M tokens of context while Claude Code, not recognizing its ID, assumes some other window. To correct that, mark the ID as a 1M model at the place where you set it. The marker makes no difference when 1M context has been turned off, since the window then comes out identical in both spellings. The marker is `[1m]`, added to the end of the ID, so a model called `my-gateway-opus` is launched like this:

```bash
claude --model 'my-gateway-opus[1m]'
```